**Glossary: terms met when researching Claude Fable 5.1**

**Claude Fable 5.1.** A legacy Claude model, ID `claude-fable-5-1` on the Claude API, released September 1, 2026. The current Fable model is Claude Fable 5.2.

**Claude Mythos 5.1.** A model with the same capabilities, specifications and pricing as Claude Fable 5.1, limited to organizations verified through Anthropic's verification programs, such as the Cyber Verification Program.

**System prompt (published).** The prompt that Claude Fable 5.1 uses on claude.ai and in the Claude apps, which Anthropic makes public. It is filed with the Claude Platform release notes, in the system-prompts area: https://platform.claude.com/docs/en/release-notes/system-prompts/claude-fable-5-1. Do not confuse it with the system card, despite the similar name.

**System card.** The document that reports safety evaluations and deployment decisions. Claude Fable 5.1 and Claude Mythos 5.1 share one, and its address names both: https://www.anthropic.com/claude-fable-5-1-mythos-5-1-system-card. A reader asking how the models were evaluated for safety needs the card, while a reader asking what prompt the Claude apps give Claude Fable 5.1 needs the system prompt page.

**Lifecycle status.** The label that says where a model stands. For Claude Fable 5.1 it is Active (legacy).

**Retirement commitment.** The statement about when a model may be retired. For Claude Fable 5.1, retirement is not sooner than September 1, 2027.

**Model deprecations.** The Claude Platform page, https://platform.claude.com/docs/en/about-claude/model-deprecations, that gives lifecycle status and retirement commitments. Its scope is all Claude models, which means Claude Fable 5.1 is one of them.